**Handing deep analysis from a command to an agent**

To pass work such as deep code analysis to an agent, a Claude Code plugin command mentions that agent by name. In Anthropic's example the prompt line is:

```markdown
Initiate deep code analysis of @$1 using the code-analyzer agent.
```

One condition applies: the agent's definition has to live in the plugin's `agents/` directory. The launched agent can reach the same plugin resources. The plugin-features reference of the plugin-dev command-development skill says the launch mechanism, which Claude uses automatically, is the Task tool.